The enterprise-search plugin's `search` skill, from Anthropic, tells Claude to work out which MCP sources are connected before it searches, by looking at the available tool list. Common sources are named by placeholders that stand for a category of tool: ~~chat, ~~email, ~~cloud storage, ~~project tracker, ~~CRM and ~~knowledge base. Any other MCP-connected service is supported too. When nothing is connected, the skill has Claude show a message that begins:

```
To search across your tools, you'll need to connect at least one source.
Check your MCP settings to add ~~chat, ~~email, ~~cloud storage, or other tools.
```